**What happens when `read_pdf_content` in PDF Tools finds no text?**

If a selected `read_pdf_content` extraction has no text, PDF Tools returns a rendered image of page 1 when one is available. That fallback concerns the first page. The plugin's Claude marketplace listing warns that raster pages after page 1, meaning pages that exist as images, should be treated as potentially unrecognized by broad text reads. The same caution applies to mixed documents that contain both text and raster content. For scanned or image-heavy documents, PDF Tools can render full pages or bounded regions to PNG for host or model vision.